Cloud recording and customized local recording each have a dedicated handler in the C++ recording listener that the partner-built Zoom plugin, in Anthropic's knowledge-work-plugins repository, provides for Windows Meeting SDK apps. Cloud recording status is delivered as a `RecordingStatus` value to `onCloudRecordingStatus`. A notification about a customized local recording source comes with an `ICustomizedLocalRecordingLayoutHelper*` pointer and goes to `onCustomizedLocalRecordingSourceNotification`. Both methods belong to `MeetingRecordingCtrlEventListener`.

```cpp
void MeetingRecordingCtrlEventListener::onCustomizedLocalRecordingSourceNotification(
    ICustomizedLocalRecordingLayoutHelper* layout_helper) {
    std::cout << "Customized local recording source notification" << std::endl;
}
```